"I typed the model ID as a plain string and expected it to just work," says a developer whose watchOS birdwatching log needs a Claude model missing from the constants Xcode offers.

In Claude for Foundation Models (beta, Swift, for Apple's Foundation Models framework on the OS 27 betas), constants such as `.sonnet5` arrive with the right capabilities, meaning the declaration of what that model accepts. An ID that isn't compiled in has no such declaration, and the package deliberately offers no shorthand that guesses one. Sending a field a model rejects is a hard error, so the developer states the capabilities explicitly:

```swift
let model = ClaudeModel(
  id: "claude-experimental-x",
  capabilities: .init(samplingParams: false, effortLevels: [.low, .high])
)
ClaudeLanguageModel(name: model, auth: auth)
```

This example declares a model that takes no sampling parameters and accepts only the `low` and `high` effort levels.